**Zoom Video SDK, Linux. What are the includes for the command channel and for sending raw audio?**

Both headers are in the `helpers/` folder, but neither ends in the `_helper_interface.h` suffix that most of their neighbours use:

```cpp
#include "helpers/zoom_video_sdk_cmd_channel_interface.h"
#include "helpers/zoom_video_sdk_audio_send_rawdata_interface.h"
```

The first, `helpers/zoom_video_sdk_cmd_channel_interface.h`, is for the command channel. The second, `helpers/zoom_video_sdk_audio_send_rawdata_interface.h`, is for sending raw audio data. The Linux API reference in the Zoom plugin of Anthropic's knowledge-work-plugins repository lists both among the essential headers, and they are the only two of its twelve `helpers/` entries whose file names leave out the word `helper`. Compare them with `helpers/zoom_video_sdk_audio_helper_interface.h`, which follows the usual form.